**Test setup gates workspace selection**

**Test setup** has to pass before the Claude Console lets you select a customer's Enterprise Frontier Safeguards (EFS) bucket for a workspace on Claude Platform. You click it once the customer has confirmed running the setup, and for Google Cloud Storage after a further 10 minutes. If you closed the **Connect storage** dialog box in the meantime, click **Finish setup** beside the bucket first, and run the test after that.